**Cloud provider settings inside Claude Enterprise**

Cloud provider settings in Claude Desktop's configuration mostly stop applying to a user while that user works in Claude Enterprise. Permission limits, plugin limits, and browser limits are among those that lapse. Claude displays no warning about this, even when the keys are still deployed on the computer. An organization migrating from a provider such as Amazon Bedrock should set up replacement controls before the move.